A developer at a logistics firm maintains a Model Context Protocol (MCP) server that sometimes needs the user to finish a sensitive step on a web page. His workaround is to paste a link into a tool result and hope someone clicks it.

URL mode elicitation fits this need. Elicitation is the MCP client capability through which a server asks the user for something, and proposal SEP-1036 (created 2025-07-22, Final) added a `url` mode to it. The server directs the user to a trusted URL in their browser, so the interaction happens out of band and bypasses the MCP client. The request looks like this:

```json
{
  "jsonrpc": "2.0",
  "id": 3,
  "method": "elicitation/create",
  "params": {
    "mode": "url",
    "elicitationId": "550e8400-e29b-41d4-a716-446655440000",
    "url": "https://github.com/login/oauth/authorize?client_id=abc123&state=xyz789&scope=repo",
    "message": "Please authorize access to your GitHub repositories to continue."
  }
}
```

SEP-1036 records the design as accepted, and the current MCP specification governs what he must implement.